Consider the instruction "When creating financial models, use this validation framework." It matters only during financial modeling. Placed in Claude's custom instructions, it would sit among preferences that apply universally, and a detailed framework would clutter them. The better home is a skill. Skills in Claude switch on only for the type of work they cover, and they have room for much more material, from long instructions to whole reference libraries.